A Claude-powered campsite-booking agent makes five model calls per request, and some calls fail and are retried. Its developer must decide which number to log as the speed of each test task.

In a latency-focused eval hill-climb, which reruns a fixed eval after each change, every result row has a `latency_s` field holding that task's value on the wait being optimized. If the target is time to finish, the field takes the whole task's seconds. If the target is a first-token metric, it takes the first call's value. One gap needs attention: the `latency_s` written by the runner scaffold leaves out retry waits and failed attempts. Since retries may be part of this agent's slow tail, the developer records them separately.